# Design Note: Bounded Authority in MCP Community Roles

SEP-2148, the contributor ladder of the Model Context Protocol (MCP) project (created 2026-01-15, status Final), delegates real powers to community roles and attaches limits to them. This note sets the powers and limits side by side for Working Group (WG) Leads, Interest Group (IG) Facilitators and Community Moderators.

**Group operations.** WG Leads and IG Facilitators run their groups, yet spec approval lies outside their authority. When they lack Maintainer status, merge decisions are made by working with Maintainers. Experience in either position is valuable for advancing to Maintainer.

**Proposals.** A SEP is one of the project's numbered proposals, and WG Leads and Maintainers may sponsor one. WG Leads may also triage SEPs and close those that do not fit the group's roadmap. Three constraints apply: the SEP must be in the Lead's scope area, the rationale must be documented, and the author may appeal to Core Maintainers.

**Moderation.** Community Moderators hold moderation rights on Discord and GitHub Discussions, can use moderation tools and private moderation channels, and appear in the community moderator roster. Their sanctions for Code of Conduct violations are warnings, mutes and temporary bans. Personal involvement in an incident obliges a moderator to recuse, and Core Maintainers then handle it directly.

**Loss of a role.** Core Maintainers may remove a moderator for failing to uphold moderation standards or for Code of Conduct violations, and a moderator may leave voluntarily at any time. Across the ladder, code of conduct violations or sustained non-participation can lead to a role being revoked after appropriate review processes.

Core Maintainers recur as the check: they hear SEP closure appeals, take over recused incidents and may remove moderators.